**Q: I assumed Zendesk needed a big engineering group and a year or more to ship its custom agent builder. Is that about right?**

No, both the team and the timeline were smaller than that. According to Anthropic's Zendesk case study, a five-person team built the custom agent builder, which is the tool Zendesk customers use to create their own AI agents running on Claude. The team worked with Claude Code and the Claude Agent SDK, and it went from proof of concept to early access in four months. Once early access opened, the custom agents reached 1 million executions within seven weeks.